`delta.type` separates the two kinds of content that a `content_block_delta` event carries when the Claude API streams a thinking summary (`display` set to `"summarized"`). A value of `thinking_delta` means a piece of the summary, read from `delta.thinking`. A value of `text_delta` means a piece of the answer, read from `delta.text`. Python SDK code gives each type its own branch:

```python
delta = event.delta
match delta.type:
    case "thinking_delta":
        print(delta.thinking, end="", flush=True)
    case "text_delta":
        print(delta.text, end="", flush=True)
```